Rosa runs a small ceramics studio, and customer questions reach her from several directions. She already uses Claude and wonders whether there is something she can add to it for customer support that comes in through more than one channel.

The Claude marketplace lists a plugin for this purpose, titled "Omnichannel Customer Support - Chatway". Omnichannel means covering several communication channels together, such as live chat, messaging apps and email. The listing states the plugin's purpose in its first sentence: "Manage omnichannel customer support in Claude with Chatway." Chatway is a customer service helpdesk, and the plugin is how that support work is managed in Claude.

Rosa can find the listing at https://claude.com/marketplace/plugins/chatway-customer-support.